Going beyond the automation of single tasks and applying agents to a whole business was the aim one hedge fund administrator set for its work with Claude. Its chief executive phrased the ambition as "to agentify the business, not just automate individual tasks." Anthropic published the remark on December 18, 2026, attributing it to Jessica Zoob, CEO of Morgan Stanley Fund Services.